Customer tickets at Ngozi's software company live in Zendesk, engineering work lives in Jira, and deals live in Salesforce. As head of operations, she is weighing a shared database for her team's agents, and her first concern is whether it can stay in step with the systems already in use.

She checks the Airtable plugin's page in the Claude plugin marketplace. According to that listing, Airtable offers sync integrations to Jira, Salesforce, Zendesk, Google Drive, Databricks, "and the rest of your stack, all backed by enterprise governance." All three of Ngozi's systems appear by name, along with Google Drive and Databricks. The listing names only those five, covering other tools with the general phrase about the rest of the stack. Both the sync and governance statements are the listing's claims about Airtable, published at https://claude.com/marketplace/plugins/airtable.